Auto, the Claude Enterprise model router, is not accessible to members on Efficient mode. At its beta launch on December 14, 2026, it was also not yet available for some organizations. Anthropic said these included organizations that use zero data retention, a HIPAA-ready configuration, or customer-managed encryption keys.